**Provider** is the field of a Claude Console OpenTelemetry destination where you pick the observability platform that will receive Claude API spans. Choose **Custom** when your platform isn't in the list. Picking a listed platform changes the form: the Console asks for that platform's own details, such as an API key, in place of the **OTLP endpoint URL**, **Request headers**, and **Traces endpoint URL** fields.